List projects, in the Compliance API, returns every claude.ai project in the organization. Its results include deleted classic projects and projects that nobody has used. The project ID, which the beta project tag endpoints need, is in the `id` field. Calling it requires that the Compliance API is turned on and that the key has the `read:compliance_user_data` scope.